**Four uses of agentic coding tools in Anthropic's Code Modernization Playbook**

The chapter "Real-world code modernization use cases" in Anthropic's Code Modernization Playbook says that code modernization removes the technical barriers that prevent organizations from implementing innovative customer experiences and operational improvements. It presents four use cases for agentic coding tools like Claude Code: language migration, platform modernization, architecture transformation and integration modernization. The first three differ in what part of a system they change.

Language migration changes the programming language. According to the playbook, agentic coding tools let organizations carry out complex migrations that keep the business logic intact while gaining the benefits of a modern language. It gives three examples. Banks can move transaction processing systems from C to Java, which enables cloud deployment. VB6 applications can become C#/.NET implementations that support web interfaces. Data processing pipelines can go from Perl scripts to Python frameworks that integrate with modern data science tools.

Platform modernization changes where and how the software runs, turning legacy platforms into modern, scalable architectures. In one of the playbook's examples, scheduled processing scripts become serverless functions that scale automatically with demand. In the other, on-premise systems move to Kubernetes clusters, where container orchestration provides resilience.

Architecture transformation changes how an application is divided. The playbook describes development teams using agentic coding solutions to break a monolith, meaning one large application, into microservices that can be developed, deployed and scaled independently. This work requires careful analysis of the existing code to identify three things: service boundaries, shared data dependencies and transaction boundaries.